**Checking a model ID before building an agent on it**

Before you commit an agent to a model, look for its exact ID among these five groups:

- Opus: `claude-opus-5-6`, `claude-opus-5-5`, `claude-opus-5`, `claude-opus-4-8`, `claude-opus-4-7`, `claude-opus-4-6`, `claude-opus-4-5-20251101`
- Sonnet: `claude-sonnet-5-6`, `claude-sonnet-5-5`, `claude-sonnet-5`, `claude-sonnet-4-6`
- Mythos: `claude-mythos-5-2`, `claude-mythos-5-1`, `claude-mythos-5`, `claude-mythos-preview`
- Fable: `claude-fable-5-2`, `claude-fable-5-1`, `claude-fable-5`
- Haiku: `claude-haiku-5-5`, `claude-haiku-4-5-20251001`

That makes seven Opus, four Sonnet, four Mythos, three Fable and two Haiku IDs. Taken together, they are the supported models of Claude Managed Agents, which is in beta.